After losing a folder of test fixtures, Arjun wrote the deny rule `Bash(command:rm *)` for Claude Code. The next launch greeted him with a startup warning, and the rule had no effect.

The `Tool(param:value)` form, which denies or prompts based on an input parameter, can't match a tool's primary content field. Those fields are `command` for Bash and PowerShell, `file_path` for Read, Edit, and Write, `path` for Grep and Glob, `notebook_path` for NotebookEdit, and `url` for WebFetch. A compound command could bypass `Bash(command:rm *)`, so Claude Code ignores it and warns at startup. The tool's own specifier syntax does the job:

```json
{
  "permissions": {
    "deny": ["Bash(rm *)"]
  }
}
```

For files and sites, the equivalent forms are `Read(./path)` and `WebFetch(domain:host)`.